The `span.outcome_evaluation_end` event in Claude Managed Agents has a `result` field, and one of its values is `"interrupted"`. An outcome is the rubric-graded iterate loop started with `user.define_outcome`. If one is active when the client sends `user.interrupt`, the interrupt marks the result with that value in addition to halting the agent. This does not happen at a budget pause, where the interrupt is accepted and ignored.